**An older `contract_version`**

`contract_version` is a required integer on both the supplier bid and the selection record in Anthropic's claude-for-manufacturing plugin. When a record's version is older, the supplier-bid contract tells the `quote-build` skill to read the fields it knows and treat the rest as absent. This follows the contracts README, which holds the rules that govern every contract in the plugin.

```yaml
contract_version: 1
```